Someone "tidied" the deploy command for a trivia-night generator's S3 bucket before running it, and the connection test now can't assume the verify role.

In customer-owned storage for Enterprise Frontier Safeguards (EFS, in beta), edits to the **Connect storage** dialog's command can leave the external ID or role names wrong, so **Test setup** fails. The remedy depends on the edit:

- **Organization ID:** run the dialog's command again. If Terraform stops because the ID changed, its message says what to add.
- **`RoleDigest` with CloudFormation, or a changed organization ID on a stack named differently from the dialog's command:** open the stack whose deploy succeeded in the AWS CloudFormation console. **Created time** on **Stack info** and `BucketName` on **Outputs** decide what comes next. If the stack predates your first deploy for this bucket yet shows this bucket, run nothing more and contact your Anthropic account team at once.